# Shrinking screenshots without losing small targets

A large display creates two competing demands for the computer use tool, the Claude API feature that gives Claude screenshot, mouse and keyboard control of a desktop. Images have to be small enough to be accepted and detailed enough to click on.

The size demand is strict with `computer_toolset_20260801`. A screenshot or zoom image over the model's image limits is rejected with a validation error and is not downscaled for you. Every model that supports the toolset accepts up to 2,576 pixels on the long edge and 4,784 visual tokens. Your application resizes each image before returning it and converts Claude's coordinates back to screen space.

Resizing has a cost. When clicks reach the right area but miss, suspect a very small target, detail lost in reducing a 4K or larger source, or a distorted aspect ratio. The remedies are to preserve the aspect ratio, to capture at lower DPI or crop to the relevant region, and to implement the `zoom` member, which lets Claude inspect a region at full resolution.

Zoom is on by default in the toolset. The earlier tool behaved the opposite way, with `enable_zoom` defaulting to `false`. An environment that implements zoom needs no `configs` object. One that lacks zoom should switch it off:

```json
{
  "type": "computer_toolset_20260801",
  "configs": {
    "zoom": { "enabled": false }
  }
}
```

Models also differ in how they tolerate reduction. Among those using the beta `computer_20251124` tool, Claude Sonnet 4.6 is more robust under heavy downscaling than Claude Opus 4.6 and clicks with greater mechanical precision. Claude Opus 4.7 is roughly comparable to Sonnet 4.6 in precision and needs less downscaling because its resolution limit is higher.